**Q: I've always figured that answering a bad review with an apology plus our records and policy is the professional approach. Does the Small Business plugin's review-reputation skill agree?**

It doesn't. Anthropic's review-reputation skill uses nearly that reply as its bad example for a negative review: "We're sorry you feel this way. Our records show the technician arrived within the scheduled window and our policy clearly states that parts orders can take 5-7 business days. We pride ourselves on customer service and hope you'll give us another chance." The skill finds three faults in it. The reply is defensive, it cites policy at someone who is upset, and it reads as a rebuttal to every future customer who finds it.